An architecture studio bills Claude costs back to client jobs, one project per job. Its billing script finds report rows with no project at all, and the developer suspects a bug.

Those rows are expected in Claude Platform's Usage and Cost Analytics API reports by project (beta, header `analytics-usage-cost-2026-08-24`). Usage that is assigned to a project when it occurs stays in that project. Some usage has no project at that moment, and it comes from two places:

* Some sessions, such as a Cowork session started on claude.ai or a chat in Chat and Cowork unified, which brings Cowork's features into claude.ai chat.
* The part of a session's usage from before the session was added to a project.

If a designer works in a session and adds it to a client's project later, the earlier usage was unassigned when it occurred. With `group_by[]=claude_project_id`, the script should handle rows with no project.